"A general assistant whose tools run in a sandbox you host on a cloud provider" is how claude-quickstarts describes the demo agent used by its webhook-started self-hosted sandbox providers. The model configured for that assistant is `claude-opus-5-5`. In the frontmatter of `managed-agents/self-hosted-sandboxes/webhook-demo/agents/webhook-demo.md`, the `model` and `name` fields appear as follows, giving the agent the name "Self-hosted sandbox demo (webhook providers)":

```yaml
name: Self-hosted sandbox demo (webhook providers)
model: claude-opus-5-5
```